**Half our team is on an older Claude Code build, and for them the status line and allow rules from managed settings vanish after signing in to our Enterprise Admin Console org. The others are fine. What's the cutoff?**

Version 2.1.337. In Claude Code versions before it, several more of the computer's managed settings stop applying when a developer signs in: `permissions.allow`, the default permission mode, `agent`, `skillOverrides`, and `statusLine`. The computer's `allowedMcpServers` also stops applying on those versions, unless the computer sets `allowManagedMcpServersOnly` too.

On 2.1.337 and later, `permissions.allow` applies together with your console settings. The default permission mode, `agent`, and `skillOverrides` persist, and `statusLine` and `allowedMcpServers` apply unless you set them in the console.